**Can I refer to the upload by filename alone in my instructions?**

*I attached `orders.csv` to a Claude Managed Agents session with `mount_path: "/orders.csv"`. Surely "open orders.csv" is enough, since it's in the agent's current folder?*

It isn't in the current folder. The agent's working directory defaults to `/workspace`, while uploaded files are mounted under `/mnt/session/uploads/`. The bare `mount_path` isn't the real location either, because that value is rooted under the uploads directory. Your file is at `/mnt/session/uploads/orders.csv`.

Spell out that full path in any prompt that points the agent at the file, for example: "Summarize the data in `/mnt/session/uploads/orders.csv`." If you attach a file without a `mount_path`, the path to give is `/mnt/session/uploads/<file_id>`, with the ID from the Files API upload filled in.